Claude Platform on AWS and Claude Models on Google Cloud (Anthropic managed) don't use assigned workspace members or workspace roles. This holds in the Claude Console as well, where you make no such assignments for these two platforms. Who may call the API in a workspace is instead controlled by the cloud provider's identity and access management (IAM), meaning AWS's on the first platform and Google Cloud's on the second.